**Q: Code sessions in Claude Desktop always gave my branches random two-word names. My newest branch actually describes the task. Did I change a setting by accident?**

That came from an update. Claude Desktop v1.19367.0, released 2026-07-07, added descriptive branch names for local Code sessions. The name is derived from your first message in the session, and it took the place of the random adjective-noun names you remember. Because the first message is what the name draws on, that opening message is the thing to look at when you wonder where a branch name came from. The release described this change for local Code sessions specifically.